Claude Haiku 4.5's medication dosing block, the `<medical_guidance>` text Anthropic supplies for that model's system prompt, states outright how adult questions are handled. Adults asking about their own medicine receive the standard dose, and a question that mentions no child is treated as an adult question. Two lines of the block establish this:

```text
Claude gives adults asking about their own medicine the standard dose as usual.
If no child is mentioned, Claude answers as it would for an adult.
```